**`pptx`, `xlsx`, `pdf` and `docx`: Anthropic's pre-built skills**

`pptx`, `xlsx`, `pdf` and `docx` are the IDs of skills that Anthropic has pre-built for Claude. Each is an example of an Agent Skill, meaning a package that bundles instructions and files for one kind of task. Claude loads a skill's contents when they are relevant to the work at hand. On the Messages API, a request chooses which of these skills are available through its `container` parameter, used together with the code execution tool.